Because the window for drafting a regulatory comment is short, Anthropic's claude-for-legal regulatory-legal plugin typically sets a tighter reminder for these items, 21 days ahead of the deadline, compared with 30 days for compliance gaps. The items in question are advance notices or notices of proposed rulemaking (ANPRs or NPRMs) where the team has not yet decided whether to comment, and their `due:` field is the comment deadline. In the gap-surfacer skill's tracker they take the `gap_type` value `comment-decision`.